**Q: I came across something called Eon while browsing plugins for Claude. What is it?**

Eon is a plugin listed in the Claude marketplace at claude.com/marketplace/plugins/eon. The listing describes it as the Eon MCP server, and says that it "exposes the Eon AI agent tools and skills for multi-cloud backup, recovery, inventory, and onboarding." Those four areas define its scope. Adding it to Claude brings in a connector named Eon plus a set of skills, each aimed at one task on the Eon platform. Examples include connecting AWS or GCP accounts, creating a backup policy, querying storage consumption, and planning a restore after a ransomware finding.